IAM on Claude Platform on AWS offers no way to restrict a reviewer to the Safety Cases of a single workspace or a single region. Access to the Safety Cases API, used for reviewing messages flagged by automated safety monitoring, is granted at account scope with `Resource: "*"`. Recipients should therefore be principals trusted with every Safety Case and flagged message in the organization. This applies to `RevealAccountComplianceReviewCases`, `RevealAccountComplianceReviewNotices`, `RevealAccountComplianceReviewItem`, and `RespondToAccountComplianceReviewCase`.